`for` in Python and `for await` in TypeScript are enough to iterate a complete Workload Identity Federation (WIF) list of service accounts, issuers or rules, because the Anthropic SDK requests further pages on demand. Other languages use a method: `ListAutoPaging()` (Go), `autoPager()` (Java), `Paginate()` (C#), `auto_paging_each` (Ruby), `pagingEachItem()` (PHP) and `auto_pager()` (Rust). The `ant` CLI also fetches more pages as needed.

```python
import anthropic

client = anthropic.Anthropic()

for issuer in client.organization.federation.issuers.list(limit=20):
    print(f"{issuer.id}: {issuer.name}")
```